**Q: Exit tickets are sorted. Now what? Does the ELA plan from `k12-lesson-differentiation` say what to do with each pile?**

It does, in the Next Steps section that closes the teacher plan. The `k12-lesson-differentiation` skill in anthropics/k12-teacher-skills routes students by their exit ticket result:

- **Got it (exit ticket passes):** the plan connects these students to the forward standard or the upcoming lesson.
- **Almost there:** the plan gives a targeted small-group or conferring move and names the specific gap to address.
- **Needs re-teaching:** the plan gives a specific reteach strategy, or a Tier 2/3 flag if the gap is persistent.

These three labels match the sort buckets of the exit ticket in the plan's Formative Check.